"Base64 sources only" is the restriction on Claude's PDF support on three platforms: Amazon Bedrock, Amazon Bedrock (bedrock-runtime) and Claude Models on Google Cloud (Google managed). A base64 source is a `document` block source that holds the encoded file in the request, written as `{"type": "base64", "media_type": "application/pdf", "data": pdf_data}`. On those three platforms it is the one accepted way to supply a PDF, so a source that refers to an uploaded file by `file_id` is not an option there.